Tagging an outgoing message with a kind like `coordinator` or `channel` doesn't mark it as coming from someone else: by default Claude treats such a message as the user's. Those kinds are for Claude Code and Anthropic servers to assign. An application built on the TypeScript Agent SDK has two values it can put in a message's `origin` field (type `SDKMessageOrigin`). Text the user typed gets `{ kind: "human" }`. A scheduled run the application declares, supported from SDK v0.3.280, gets `{ kind: "task-notification", subkind: "scheduled-trigger" }`.